Fatima is on call for a nightly reporting pipeline built on Claude Managed Agents. One morning a workflow run has not finished, and her alerting code meets an error kind it has never seen. She needs to know where the reason lives and what to do with an unfamiliar one.

In the beta API, `BetaManagedAgentsWorkflowRunErrorObject` explains why a workflow run did not finish, or was not created. Its variants include:

```
BetaManagedAgentsTimeoutWorkflowRunErrorObject
BetaManagedAgentsProgramWorkflowRunErrorObject
BetaManagedAgentsUnknownWorkflowRunErrorObject
```

There are two further variants, and more types may be added, so no fixed list in her code is guaranteed to stay complete. For that case the rule is specific: on the `workflow_run.status_ended` event, when the error `type` is one she does not recognize, she should rely on the event's `result.type`. Fatima adds that fallback to her alert handler.